**Q: If I count `claude_artifact_partner_send_requested` events, do I get the exact number of copies Claude made in partner apps?**

That count won't be exact, for two reasons. First, in the Claude Compliance API this activity records the request: a member used "Send to" on an artifact to ask Claude to make a copy in a partner application, meaning a third-party application listed in Claude's connector directory. It is recorded whether or not Claude made the copy. Second, the member's Claude app is what reports these requests, and some of them may not be recorded. So an event doesn't prove a copy exists, and a missing event doesn't prove nobody asked.

```
GET /v1/compliance/activities?activity_types[]=claude_artifact_partner_send_requested
```